**Can an analytics key reveal the names of members' personal skills?**

*I hold our organization's analytics key, so I figured I'd see the name of every skill anybody uses. Personal ones mostly come back nameless. Am I missing a setting?*

That is how Get Skill Usage (`GET /v1/organizations/analytics/skills`, Claude Enterprise plan, `read:analytics` scope) works. The names of members' own skills, meaning private skills and those from a personal plugin, are not disclosed to analytics-key holders, so the human-readable `skill_display_name` field is null on those rows.

One exception explains why you see a few names. If the skill's owner used it from Claude Code or Cowork during the requested period, `skill_display_name` shows the name which that client reported at the time.